Microsoft 365 appears twice among the connectors of the Customer Support plugin in `anthropics/knowledge-work-plugins`. It is the included server for the email category, whose placeholder is `~~email`, and also for the cloud storage category, whose placeholder is `~~cloud storage`. A placeholder here is the token that plugin files use for whatever tool the user connects in a category. The plugin's `CONNECTORS.md` names no other options for either of these two categories.